**Interview guide: four questions for a Claude API developer, with strong answers**

**1. Our TypeScript service is being rewritten in Rust. How does request ID handling change?**
A strong candidate knows that the Anthropic TypeScript SDK uses two names, `_request_id` on top-level response objects and `requestID` on SDK errors. The Rust SDK uses `request_id()` for both. Other response headers come from `.withResponse()` in TypeScript and `.with_response()` in Rust.

**2. That service runs on Claude Platform on AWS. Which value finds a request in CloudTrail?**
Listen for `x-amzn-requestid`. This AWS request ID is the primary of the two IDs in each response, and CloudTrail indexes it. The candidate should read it with the SDK's raw-response accessor, the header-reading feature named in the first answer, or `with_raw_response` in Python.

**3. A prompt ends with an assistant message containing `{` to push the model toward JSON. What happens on Claude 4.6 and later models?**
This technique is prefilling, and those models do not support it, nor does Claude Mythos Preview. The API returns a 400 `invalid_request_error`: "This model does not support assistant message prefill. The conversation must end with a user message." Acceptable replacements are `output_config.format`, structured outputs on models that support them, or instructions in the system prompt.

**4. A response has status 200 and `stop_reason: "server_timeout"`. What does it mean?**
The request reached the server's time limit with Resumable Messages enabled. This beta feature is intended for requests that can reach that limit, and it ends them this way instead of with a `timeout_error`. The best answers mention both the beta status and the fact that exceptions exist.